**Q: My understanding was that Agent Skills only fire when Claude decides to use them. Is that how the `claude-api` skill works?**

That is only half of it. The `claude-api` skill, which supplies Claude with reference material for the Claude API and Claude Managed Agents (beta), has two activation paths.

The automatic path depends on your code or your request, for example an Anthropic SDK import or a request to debug Claude API code.

The manual path is under your control. In any environment where the skill is installed, type:

```text
/claude-api
```

You can send the command bare, follow it with a subcommand such as `migrate`, or follow it with prose describing what you want.